**A large old budget doesn't imply `"high"`**

Two endpoints in a service call Claude Sonnet 4.6, one with a small thinking budget and one with a large one. On leaving extended thinking, it is tempting to give the first a low setting and the second `"high"`. The Claude API migration path avoids that mapping. Both endpoints start at the level recommended for Claude Sonnet 4.6, whatever `budget_tokens` used to say. The developer then compares levels on evaluations of the service's own tasks, and those results decide what goes in `output_config.effort`, the depth control for adaptive thinking.